**Q:** One of my Claude Managed Agents sessions emitted `session.error` about a web tool setting that used to be valid, and now it sits `idle`. Do I have to throw it away? And what keeps tomorrow's sessions from hitting the same thing?

**A:** The session is recoverable, and there are three steps. First, send a session tools update containing the corrected `web_search` or `web_fetch` setting, which repairs the stalled session. Second, make the same correction on the agent, so that new sessions start with the fix. Third, send a new `user.message`, because the session doesn't retry after this error. A session update that supplies `tools` is validated too, so a replacement value that breaks the domain list rules returns a 400 `invalid_request_error`.